# Five gateway configuration mistakes to avoid in self-hosted Claude Managed Agents

All five involve a self-hosted Claude Managed Agents server that sends model calls through a model gateway (`inference.provider: gateway`).

## Pasting the key into `env.var`

With `inference.credentials.supplier: env`, the required `inference.credentials.env.var` (`CMA_INFERENCE__CREDENTIALS__ENV__VAR`) takes a variable name. Put the long-lived key in an environment variable, and write that variable's name in the setting.

## Writing the streaming suffix into a Vertex-format URL

For `format: vertex-raw-predict`, `inference.gateway.url` has to end in `/{model}:rawPredict`, where `{model}` marks the model ID. Streaming is off for this format until `inference.gateway.streaming` is turned on. The server then replaces `:rawPredict` with `:streamRawPredict` for the streamed call, so the configured URL does not change.

## Trusting forwarded session metadata

Under `supplier: oauth_exchange`, an HTTP callback returns a signed assertion to the server. `inference.credentials.assertion.forward_metadata` selects session metadata keys, none by default, whose values reach that callback as `session.metadata`. They contain whatever the API caller wrote. Compare them with your own records before relying on them.

## Setting `renew_before` above the token lifetime

`inference.credentials.renew_before` defaults to `90s`. An `oauth_exchange` server drops a cached token that long before expiry and fetches a new one for the next model call. It refuses a token that is valid for less than the setting, so `10m` would rule out five-minute tokens. Keep the value under your tokens' lifetime.

## Configuring a client secret without a client ID

Authenticating to the OAuth token endpoint with a secret takes three settings under `inference.credentials.exchange`: `auth.type` (`client_secret_basic` or `client_secret_post`), `auth.secret_file` (the path of the file that holds the secret), and `client_id`, which is required whenever `exchange.auth` is set.